**Q: How would I give someone else access to a Zoom mailbox through the API, check who has it, and take it away afterwards?**

The Zoom Mail API handles this with delegates, meaning those granted access on a mailbox. The Mail reference in the partner-built Zoom plugin for Claude, in Anthropic's knowledge-work-plugins repository, lists four operations under the Settings.Delegates tag.

On `/emails/mailboxes/{email}/settings/delegates`, POST grants new delegate access (`grant_mailbox_delegate`) and GET lists the delegates on the mailbox (`list_mailbox_delegates`).

For one particular delegate, use `/emails/mailboxes/{email}/settings/delegates/{delegateEmail}`. GET returns that delegate (`get_mailbox_delegate`), and DELETE revokes the existing access (`revoke_mailbox_delegate`):

```
DELETE /emails/mailboxes/{email}/settings/delegates/{delegateEmail}
```